**Q: I set up server-managed settings in our claude.ai Team org. A few engineers run Claude Code with Console API keys. Those sessions pick up the same policy, right?**

No, they don't. Server-managed settings, one of Claude Code's organization-level controls, don't reach a session that authenticates with an Anthropic Console API key when you configure them in a claude.ai Team or Enterprise organization. The deciding factor is how the session authenticates, so the engineers using Console keys are running outside what you set up in claude.ai, and upgrading from Team to Enterprise wouldn't change that.

Treat those API-key sessions as a separate group that needs its own coverage. The Platform availability guidance for server-managed settings explains how to cover them. The managed settings file is a different mechanism that works on every provider, the Anthropic Console included.